**Checking whether an image came from Claude**

A community forum for data hobbyists wants to label charts made with Claude. The developer's plan is to mark any upload lacking origin metadata as "not AI-generated."

Half of that plan works. On the Claude API, supported media files that Claude produces in the code execution sandbox carry a C2PA Content Credential, a signed manifest in the metadata, when downloaded through the Files API. Any C2PA-compatible tool can verify it, and the open-source c2patool command-line utility is one option.

The negative label is unreliable. Re-encoding, converting to another format, taking a screenshot, or running a tool that strips metadata all remove the credential. A member who screenshots a Claude-made chart uploads an image with none. The forum can label files whose credential verifies, but absence doesn't show that Claude had no part in producing a file.